# Tool Reference: The Intuit Accountant Suite Connector

Intuit Accountant Suite is a Claude marketplace connector through which accounting and bookkeeping firms work on QuickBooks client books. Its listing names tools that Claude can use. The names fall into families by prefix: `accounts_`, `attachments_` and `bank_feed_`.

Five tools carry the accounts prefix:

```
accounts_balances
accounts_create
accounts_get
accounts_search
accounts_update
```

Another five deal with attachments:

```
attachments_begin_upload
attachments_delete
attachments_link
attachments_search
attachments_upload
```

The bank feed family is the largest of the three and can be read in smaller sets. Three of its tools have rules in their names:

```
bank_feed_create_rule
bank_feed_delete_rule
bank_feed_list_rules
```

A pair of bank feed tools is named for transaction import, one ending in `_start` and the other in `_check`:

```
bank_feed_transaction_import_check
bank_feed_transaction_import_start
```

The remaining nine bank feed tools are these:

```
bank_feed_categorize
bank_feed_check_posting_status
bank_feed_delete_excluded
bank_feed_get_match_candidates
bank_feed_list_connections
bank_feed_list_transactions
bank_feed_review
bank_feed_run_read
bank_feed_sync
```

Some patterns make the names easier to remember. Both the accounts and attachments families have a search tool, `accounts_search` and `attachments_search`. Attachments have two upload names, `attachments_begin_upload` and `attachments_upload`. Three bank feed tools begin with `bank_feed_list_`, and they end in `connections`, `rules` and `transactions`. The word "delete" appears in `attachments_delete`, `bank_feed_delete_rule` and `bank_feed_delete_excluded`, while none of the five accounts tools has it.